"Contact Center App Lifecycle and Context Switching" is a use-case guide in the Zoom plugin, which lives in the `partner-built` folder of Anthropic's knowledge-work-plugins repository on GitHub. Its subject is building a Zoom Contact Center app that survives engagement switching, meaning an agent moving between active engagements, without losing work that is still in progress. The guide covers the skills needed, the problem, a recommended pattern and the failure modes to avoid.